**Split View submenu in Claude Desktop's Code area**

Split View was added as a submenu of the View menu in Claude Desktop v1.44121.1 (2026-09-02), among the Code changes. It opened a new session either beside the current one or below it. In the same change, side panes became able to open in a window of their own; these panes included diff, terminal, plan, preview, and others.